Sorting-line dashboards, weighbridge terminals and one materials-pricing MCP server all have `10.x` addresses at a recycling plant. The developer connecting the pricing server to Claude Enterprise wants to limit which addresses the stack can be made to call.

The MCP tunnel's proxy has a setting for this. In `config/mcp-proxy.yaml` on Docker Compose, `upstream.allowed_ips` is a list of IP ranges that protects against server-side request forgery, an attack that tricks a server into sending requests to unintended hosts.

The reference config shows a broad range:

```yaml
upstream:
  allowed_ips:
    - 10.0.0.0/8
```

At the plant, that range would cover the dashboards and terminals too. Set the narrowest ranges that cover the servers you route to. For a single server at `10.0.12.7`, that's one address:

```yaml
upstream:
  allowed_ips:
    - 10.0.12.7/32
```